Planning Center is a listing in the Claude marketplace, the catalog of plugins and partner listings on claude.com. Its tagline reads "Interact with your church data". The listing connects Planning Center to Claude, and once the two are connected, a user can interact with their ministry data through natural conversation. The listing page carries an "Add to Claude" link.